**Worked example: diagnosing a green build that skips tests**

A continuous integration (CI) pipeline can report success while running fewer tests than it should. INC-2001, an invented on-call chat thread in Anthropic's On-Call Kit repository (anthropics/oncall-kit), works through that case. The file is `test-fixtures/corpus/threads/INC-2001.md`, one of the kit's fictional test fixtures, and its title marks it "FICTIONAL — test fixture". It does not record a real outage.

**The symptom.** The made-up reporter writes: "my PR deleted a test on purpose and CI still passed — something is silently skipping tests." As far as the reporter can see, no alert fired, so the incident begins with a person's message rather than a page.

**The questions the responder asks, in order:**

| Question | Evidence consulted |
|---|---|
| Is runner capacity the problem? | `runner.available`, which is flat, so the guess is ruled out |
| How wide is the failure? | `sum(ci.test.failures) by (pipeline)` for 6h versus yesterday |
| What changed recently? | Releases feed, plus merges to `ci/` paths in the last 2h |
| What do the logs show? | One full failure log from the log store, read beyond its summary |

**The answer.** The fault lies in the skip-filter config, which over-matched once a lint rule had changed. The telling signal is the executed-test count, which dropped even though CI kept passing. Reverting the filter change brings that count back up.

**The close.** The incident is resolved only after metrics return to baseline, in a message stamped +34m. The sequence runs from discarding a first hypothesis with a metric, through scoping, timeline and log review, to root cause, revert and confirmation.